**`AllowedInferenceGeo`**

`AllowedInferenceGeo` is a type defined in the Claude platform's Workspaces API, listed in the reference under the heading "Allowed Inference Geo." It is a string type with exactly two possible values, `"global"` and `"us"`, both written in lowercase. No third value is documented for it.

```
AllowedInferenceGeo = "global" or "us"
```